Every Friday, an open-source project's maintenance bot asks a Claude session to digest the week's new issues. Its maintainer wants that step to appear in the traces under a name that he chose, with the Claude work beneath it.

In C#, an `ActivitySource` creates the application's own OpenTelemetry spans, and `StartActivity` opens one. An Anthropic C# SDK call made inside the `using` block is wrapped by that span:

```csharp
var source = new ActivitySource("MyService");

using (source.StartActivity("summarize_issues"))
{
    // parameters holds a user.message event.
    await client.Beta.Sessions.Events.Send(session.ID, parameters);
}
```

The call shown is under the SDK's `Beta` namespace and sends a `user.message` event to an existing `session`. A second step is required: the tracer provider has to list both sources.

```csharp
using var tracerProvider = Sdk.CreateTracerProviderBuilder()
    .AddSource("com.anthropic.sdk.csharp*")
    .AddSource("MyService")
    .AddConsoleExporter()
    .Build();
```